`order` takes one of two values, `asc` or `desc`, on Get chat messages, the Claude Compliance API endpoint that returns a Claude Enterprise chat's messages. The endpoint also accepts range bounds on two timestamps, `created_at.*` and `updated_at.*`, where the suffix is `gt`, `gte`, `lt` or `lte`. The following request combines a lower bound on `created_at` with descending order:

```bash
curl --fail-with-body -sS -G \
  "https://api.anthropic.com/v1/compliance/apps/chats/claude_chat_01H5CWunD7RpVJ5bHa8RCkja/messages" \
  -H "x-api-key: $ANTHROPIC_COMPLIANCE_ACCESS_KEY" \
  -H "anthropic-version: 2026-10-21" \
  --data-urlencode "created_at.gte=2026-04-10T00:00:00Z" \
  --data-urlencode "order=desc"
```